The opening turns of the car insurance chat, the sample interaction in Anthropic's customer support agent guide, give Claude three jobs in order. When the customer initiates the chat, Claude greets them warmly and gets the conversation going. When the customer asks about insuring a new electric car, Claude supplies relevant information on electric vehicle coverage. When the questions turn to needs that are unique to electric vehicle insurance, Claude gives accurate, informative answers and includes links to the sources.